A helpdesk ticket router is supposed to fetch a token from Okta and use it to reach the Claude API, but Okta turns the request down. The developer created the service app and set the audience, yet never defined anything for the app to ask for.

In Workload Identity Federation (WIF), the workload first gets a JWT from Okta through the `client_credentials` grant, then exchanges it with Anthropic for a short-lived access token. Okta rejects `client_credentials` requests that do not include a granted scope.

Two items belong on the Okta custom authorization server:

1. At least one scope that the service app can request, for example `anthropic.access`.
2. An access policy with at least one rule that allows the service app to request that scope.

The router's token request then includes the scope, as in the form field `"scope": "anthropic.access"`.